# Worked Example: Moving an Existing Prompt to Claude with the Anthropic Console

Suppose a team has a prompt that summarizes product reviews, and the prompt was originally written for another AI model. The team wants to use it with Claude. This hypothetical walkthrough shows how features of the Anthropic Console apply.

**Refining the prompt.** A developer runs the prompt through the Console's prompt improvement feature, which refines prompts automatically using advanced prompt engineering techniques. Anthropic calls this feature ideal for exactly this situation, a prompt written for other AI models, and also for optimizing hand-written prompts. The team now has two versions, the original and the refined one.

**Comparing the versions.** The Console can evaluate prompts against real-world scenarios. The developer has it generate test cases automatically, runs the test suite, and views the outputs of the two prompts side by side. Grading the response quality gives the team data on which prompt to deploy.

**Bringing in colleagues.** The developer shares the stronger prompt. Shareable prompts are a centralized way to develop, refine, and standardize prompts across an organization, so a product manager and a QA specialist can reach the prompt through the shared library and collaborate on it. Anthropic says this arrangement makes it easier to establish best practices and ensure consistent quality across Claude-powered applications.

**Deploying.** With the wording finalized, the developer clicks "Get Code" and receives a production-ready API call that can be deployed right away.